**Troubleshooting: `401 Authentication failed` from a long-lived Entra token on AKS**

*Symptom.* An Azure Kubernetes Service (AKS) pod using Entra Workload Identity obtains its Microsoft Entra token without trouble, but exchanging it at the Claude API's `POST /v1/oauth/token` returns a `401` `authentication_error` with the message `Authentication failed`. The response is opaque and gives no reason.

*One cause.* The Anthropic federation issuer, which is the record of your Entra tenant in Workload Identity Federation, has a `max_jwt_lifetime_seconds` limit on the token lifetime it accepts. The Microsoft Entra tile of the Claude Console's **Connect workload** wizard creates the issuer with `7500`, a little over 2 hours. That is enough for the default 60- to 90-minute lifetime of `client_credentials` tokens, but a tenant token-lifetime policy or Continuous Access Evaluation (CAE) can make Entra issue longer ones.

*Check.* Decode the Entra-issued token and subtract `iat` from `exp`. If the difference is above 7,500 seconds and the issuer still holds the wizard's value, exchanges will keep failing.

*Fix.* In the Claude Console, open the Workload identity page, go to the **Issuers** tab, edit the issuer, and raise `max_jwt_lifetime_seconds` to match the lifetime you measured. When the same tenant also runs managed identity workloads against the Claude API, use `86400`, which covers both the AKS path and the managed identity path.

*A setting that will not help.* The federation rule's `token_lifetime_seconds` looks related but governs a different token. It sets how long the Anthropic access token returned by the exchange lasts, and it has no bearing on the Entra token's lifetime. The Anthropic SDK renews that access token for you.